**Q: My MCP App checks `app.getHostCapabilities()?.sandbox?.permissions` before turning on the mic, and on my iPhone the check never passes. Isn't that the right way to feature-detect?**

Not on mobile. Claude on mobile doesn't report camera or microphone features in `app.getHostCapabilities()?.sandbox?.permissions`, so gating on that field blocks you even when access is possible. Skip the check, call the browser API such as `getUserMedia()` directly, and handle a refusal when it comes.

The refusal path matters. On iOS, access requires that the app request the camera or microphone in `_meta.ui.permissions` and that the user allow it, and a view that Claude allows to embed a site can't use either. On Android, MCP Apps have no camera or microphone access.